The `type` of a member inside a `multiagent_20261001` block decides how `agents.update()` treats that member in Claude Managed Agents (beta). A member, such as `workflows`, that arrives with a `type` other than the stored one is replaced whole and not merged. Going from `disabled` to `enabled` is one such change. Since the old member is discarded, the request has to include the member's `inline_agents` and `predefined_agents` alongside the new `type`.